**Q: I'm new to Google Cloud and setting up the Claude Office add-ins to call Vertex AI directly. Which Google hostnames have to be open?**

On top of the always-required third-party (3P) domains, the Vertex AI direct path of Claude for M365 needs four:

- `accounts.google.com` for the Google OAuth consent screen.
- `oauth2.googleapis.com` for OAuth token exchange and refresh.
- `aiplatform.googleapis.com`, the global inference endpoint.
- `<region>-aiplatform.googleapis.com`, the regional inference endpoint, with `<region>` replaced by your GCP region.

If your region is set to `us` or `eu`, also allow the multi-region inference endpoints, `aiplatform.us.rep.googleapis.com` and `aiplatform.eu.rep.googleapis.com`. Running Vertex AI direct through your own gateway with `gcp_base_url` changes this list.